**Reveal Tunnel Token fetches the value live**

Reveal Tunnel Token (`POST /v1/tunnels/{tunnel_id}/reveal_token`) in the Claude API's Tunnels API fetches the tunnel's connector token live every time it is called. Anthropic does not store the token value. The connector token is the credential used to run the tunnel. This endpoint is part of a research preview that requires the `anthropic-beta: mcp-tunnels-2026-06-22` header and may change without a deprecation period.